**Folder uploads in Claude Code Projects**

A folder upload gives the threads of a Claude Code project a folder to read, through the **New project** dialog's **Context** field or the project's **Context** tab. Hidden files and `node_modules` inside the folder aren't added. A project holds up to 10 folders and Google Drive folders combined, and single files don't count toward that limit. Projects are in public beta on Pro, Max, Ultra, Team, and Enterprise plans.